**Attribution: mandatory?** *With other vendors I've had to put a "powered by" badge in the footer, so I assumed Anthropic wants the same for Claude Managed Agents. Which badge do I add?*

You don't have to add one. For partners integrating Claude Managed Agents, which is a beta feature, use of Claude branding is optional, and a footer that never mentions Claude is fine. The naming rules come into play when you choose to reference Claude in the product. At that point you pick from the allowed forms ("Claude Agent", "Claude" within a menu already labeled "Agents", or "{YourAgentName} Powered by Claude") and avoid the disallowed ones, such as "Claude Code" and "Claude Cowork". Your product should also keep its own branding and not appear to be an Anthropic product.